The Meta-Framework (Skill 9) of the scientific-problem-selection skill, found in the bio-research plugin of Anthropic's knowledge-work-plugins repository, sets out a five-part strategy for searching the literature on PubMed. The researcher starts broad with a field overview, then gets specific about the exact approach being planned. Adjacent work on related systems and methods comes next. The fourth part finds benchmarks that show what is state of the art, and the fifth identifies the competition by asking "who else is doing this?"